**What a memory handler has to cover**

Persisting Claude's notes across conversations involves looking at files, making new ones, editing them, removing them and changing their names. In the Claude API's client-side memory tool, these operations have exact command names: `view` for looking, `create` for new files, `str_replace` and `insert` for edits, `delete` for removal, and `rename` for name changes. All of them act on files in a `/memories` directory.